**The Swift half of App Attest setup**

The Claude for Foundation Models Swift package holds the in-code configuration for App Attest, the method that lets genuine installations of an iOS or macOS app authenticate to the Claude API at `api.anthropic.com`. After registering an app integration in the Claude Console, the developer copies its client ID from the **Overview** tab and passes it to `.appAttest(clientID:)`:

```swift
.appAttest(clientID: "clid_...")
```

The app target also needs the **App Attest** capability under **Signing & Capabilities** in Xcode. This package is in beta: it requires the OS 27 betas, and its APIs might change. Attestation runs only on a physical device with a Secure Enclave, never in the Simulator.